**Pre-launch checklist for `inference_geo` on the Messages API**

The `inference_geo` setting tells Claude Platform where to run model inference: `"global"` (the default) or `"us"`. Work through these checks before releasing a Messages API integration that relies on it.

- [ ] **The model is recent enough.** If the integration uses a Claude 4-series model, it must be Claude Sonnet 4.6, Claude Opus 4.6, Claude Opus 4.7 or Claude Opus 4.8. Earlier Opus and Sonnet versions are not on any platform's support list, and sending them the parameter produces a 400 error.

- [ ] **Someone has decided between per-request and per-workspace control.** Sending `inference_geo` with each `POST /v1/messages` call allows a different value per call. Setting `default_inference_geo` for the workspace in the Claude Console chooses the geography with no edits to individual calls.

- [ ] **The chosen method exists on the target platform.** Claude Models on Google Cloud (Anthropic managed) does not let you configure a workspace's inference geo settings, so a plan built on changing the workspace default fails there.

- [ ] **The data handling status is recorded with its caveat.** Data residency is marked Eligible for HIPAA and Eligible for zero data retention. The zero data retention status carries restrictions for the category called Covered Models. The applicable endpoint is `/v1/messages` with `inference_geo`.

- [ ] **Reporting is in place.** The Usage and Cost Analytics API tracks usage and costs by inference geo. This matters because `"us"` traffic on Claude 4.6 and later models is priced at 1.1x the standard rate.

- [ ] **Capacity plans assume one pool.** Rate limits are shared across all geos.